A robotics lab's weekly report marks a claude.ai project as gone because asking for its labels returns "not found." The team lead opened that project this morning on her registered laptop.

The project may be protected with trusted devices. A project in the new projects experience can be protected so that people can use it only on a device that they registered as trusted. An Admin API key isn't tied to a device, so requests to Claude Platform's project tag endpoints (beta) for such a project's tags return the same `404` error as for a deleted project.

The project keeps its tags. No API shows which projects are protected, so the report can't look the status up. The developer relabels a `404` as "deleted or protected" and confirms with the people who use the project.